**Unmatched deployment names and context windows on Microsoft Foundry**

An unmatched deployment name is one that Claude Code cannot tie to a model on Microsoft Foundry. For such a name, Claude Code assumes a 1M token context window by default, so set the real window if the deployed model accepts less. The assumption depends on the version. Before v2.1.323, Claude Code assumed 200K by default; on those versions, append `[1m]` to the name in your model variables if the model accepts 1M.